**Q: I assumed the key metrics in Anthropic's people-report skill line up one-to-one with its report types, so headcount, attrition, diversity, and org health. Is that how they're grouped?**

They are grouped differently. The people-report skill, in the human-resources plugin of Anthropic's knowledge-work-plugins repository, does have those four report types, but it sorts its key metrics into a separate set of four categories: retention, diversity, engagement, and productivity. Diversity is the only name that appears in both lists. Retention holds measures such as average tenure, diversity includes promotion rates by group, engagement includes survey scores and trends, and productivity includes revenue per employee.